**Am I right that a Claude Code plugin command should run one filtered MCP search rather than fetch items one ID at a time?**

Yes. Under performance optimization, the tool-usage guide in the mcp-integration skill of Anthropic's plugin-dev toolkit marks a single query with filters as the good pattern for MCP (Model Context Protocol) tools. The command makes one search call with filters such as `project_id`, `status` and `limit`, then processes all results:

```markdown
Steps:
1. Call mcp__plugin_api_server__search with filters:
   - project_id: "123"
   - status: "active"
   - limit: 100
2. Process all results
```

The pattern it says to avoid is many individual queries, in which the command calls `mcp__plugin_api_server__get_item` for each item ID and processes items one by one.